**A plugin update that looks like it did nothing**

An unchanged plugin object and no recorded event can suggest that a request had no effect. In the Claude Enterprise Plugins API, that outcome occurs when a script reselects the currently served version of a plugin that is already pinned to a version and has none waiting. The version's content scan goes unchecked too. Invisibly, though, the pin is now set through the API, so claude.ai saves leave the served version alone until someone chooses a version there or a publish goes through. The request in question is `POST /v1/organizations/plugins/{plugin_id}` with the current `served_version_id`.